**Q: Canva's autofill response already includes a thumbnail link, so the export step in Anthropic's canva-creator skill looks redundant for previews. Can't it be skipped?**

It can't, and the skill, part of the small-business plugin, tells Claude to export every design after generation and before showing previews. Its Canva API reference explains that the thumbnail returned by autofill (the call that fills a brand template) at `design.canva.ai/...` is a short-lived, authenticated CDN URL. It expires within minutes. Once expired, a markdown image that embeds it renders as a broken "Show Image" placeholder.

The reference describes the output of `POST /exports` as a permanent URL instead. That link is safe to embed in chat previews, attach to HubSpot posts and share with the business owner.